Altitude, depth and range are the three kinds of ambition that the Claude Academy course AI Fluency for Scientists (beta) suggests requesting from Claude. Altitude means going directly after the larger outcome that the work is really for. Depth means the most thorough version, done as the best person in the world would do it. Range means borrowing methods from other fields that would change what's possible.